# Design note: a turn-summary mod for Claude Code

**Goal.** Show a one-line summary under each of Claude's answers. A turn is everything Claude does in answer to one prompt, and Claude Code mods can hook `turn.start`, `turn.step` and `turn.complete` to follow it.

**Where the summary comes from.** `turn.complete` already has what the line needs: `e.durationMs` for elapsed time, `e.usage` for the turn's token totals, `e.answer` for the final text, and `e.reason`, which is one of `answer`, `aborted`, `refusal` or `error`.

**How it's displayed.** In the main conversation, an object with a `text` field returned from the hook appears beneath the answer. This JavaScript hook passes subagent turns (`e.agentId` set) and interrupted turns (`e.isAborted` is `true`) along unchanged, since both fire the event:

```javascript
on('turn.complete', async ($, e, next) => {
  if (e.agentId || e.isAborted) return next(e)
  return { text: 'Done in ' + Math.round(e.durationMs / 1000) + ' seconds' }
})
```

**Keeping per-turn state.** A later version may count activity across a turn. `turn.start` can't change anything, but its `e.turnId` identifies the same turn in `turn.step` and `turn.complete`, which makes it a usable key. Subagent turns fire `turn.start` with `e.agentId` set from Claude Code v2.1.299.

**A gap in tool counts.** Counting `tool.call` events would miss calls that the Claude API ran itself, such as calls to the advisor tool, because Claude Code doesn't run them and fires neither `tool.call` nor `tool.check`. A `turn.step` hook can read them from `result.serverToolUses`, where `result` is what `yield* next(e)` evaluates to. That field needs v2.1.290 or later and is absent when there were none.